A domain or company-data assistant, meaning a Claude-based assistant focused on one field or on a company's documents, is non-promptable on Claude Platform only if it meets three conditions. It answers solely from sources the developer controls, checks each reply against them, and declines everything else. It is promptable if end customers can ask in their own words and get Claude's answers as written, even when it covers one field or only their company's documents.